The Cloud SQL MySQL plugin is marked "Anthropic verified" in its Claude marketplace listing. The label appears on the plugin's page at claude.com/marketplace/plugins/cloud-sql-mysql, between the plugin's name and its short description. That description says the plugin connects and interacts with a Cloud SQL for MySQL database and data.